**`google-chrome` and `CHROME_PATH` in cloud sessions (Claude Code 2.1.318)**

`google-chrome` and `CHROME_PATH` lead to the built-in Chromium browser in Claude Code cloud sessions. The 2.1.318 changelog records the addition of these usual Chrome names to cloud sessions. Their purpose is to let tools other than Playwright locate the Chromium that comes built in.